A platform team's pipeline includes a homemade script that reads load-test output and blocks a merge when their MCP server gets slow or flaky. They are tired of maintaining it.

MCP Inspector load thresholds gate a CI job without parsing the summary. Each one exits `10` when breached and has its own error envelope `code`:

| Flag | `code` |
| - | - |
| `--load-max-error-rate <fraction>` (`0` to `1`) | `load_error_rate_exceeded` |
| `--load-max-p50 <ms>` | `load_p50_exceeded` |
| `--load-max-p95 <ms>` | `load_p95_exceeded` |
| `--load-max-p99 <ms>` | `load_p99_exceeded` |
| `--load-min-throughput <n>` | `load_throughput_below` |

The latency limits judge successful calls, and throughput is judged on `okThroughput`, the calls per second that succeeded. This run fails the job if more than 1% of calls fail or p99 is above 250 ms:

```bash
mcp-inspector --cli <server> --method tools/call --tool-name search \
  --tool-arg query=mcp --load --load-requests 1000 \
  --load-max-error-rate 0.01 --load-max-p99 250
```